"Deploy Claude for Mac" and "Deploy Claude for Windows" are two separate Help Center articles that cover deploying Claude, one for each platform. Both are listed as references on Claude Academy's "Set up and govern Cowork" page, which serves the teams that set up, govern, and roll out Claude Cowork in an organization.